A `pause_turn` response on a message thread is resumed with a continue request that carries no new messages. Message threads are a beta Messages API feature (header `message-threads-2026-08-12`) that keeps the conversation on the server. The resume request points to the paused response's `id` and has these fields:

```json
"messages": [],
"thread": {"type": "continue", "previous_message_id": "<paused response id>"}
```

Don't send a new `user` message while the turn is paused. If the continue request returns a 404, replay the full conversation in a new create request and include the paused response.